# Questions to settle before launching Linked billing

Linked billing is a beta feature of Claude Platform OAuth on the Claude API, and its endpoints, parameters and behavior can change. Your customers use it to pay for Claude usage in your product through their own Claude organization. You register the product as an OAuth app in the Claude Console.

**Can I try linking without registering a second app?**
Yes. Every new app begins in testing, so the production app and its test users are enough. Registering a separate app for testing is also allowed. Connections, test users, status and the operator service account (the account that bills linked customers) all belong to one app and are separate for each.

**Can I move customers to a different production app later?**
Plan not to. A connection works only with the app that the customer linked, so keep Linked billing on a single production app for as long as you offer it.

**I launched without refresh tokens. Can I add them for a linked customer?**
You can, in three steps:

1. On the app's **Permissions** tab, turn on **Offline access**.
2. Have the customer approve again, requesting `billing:attribution offline_access`.
3. Take the new connection ID from the code exchange and store it in place of the old one.

**What does "approve again" involve?**
The customer repeats the approval that they went through when they first linked. You reuse their existing user profile, and you do not unlink them beforehand.

**Is that the same as "link again"?**
No. "Link again" names a separate procedure, Link a customer again, which covers each case. Instructions for changing a live app use one term or the other, so check which one applies.